`ceiling` is the `tool.check` value that Claude Code's `hipaa-default` mod, for organizations under HIPAA, reads to find blocks. It is `deny` on an MCP tool blocked for the organization or the member's role, marked `always_deny` by a host, or named by a deny rule in managed settings. A person's or repository's rule or switch is not a block. The exception is a start by Claude Desktop through an SSH host's own launcher, or any start whose `--managed-settings` cannot be read: there a deny sent as `--settings` or `--disallowedTools` counts as managed, so a tool the person switched off is blocked.